# Troubleshooting: a `claude -p` resume of a worktree session stops

**Symptom.** A script resumes a Claude Code session that ran in a git worktree (an isolated checkout with its own branch), using non-interactive `claude -p` or the Agent SDK, and the session doesn't start.

**Check the prefix first.** A `Notice:` message on stderr means the session continued without worktree isolation. An `Error:` message means Claude Code refused the resume and stopped. Three errors are possible, each with an interactive counterpart.

| Error text | Interactive equivalent |
| :- | :- |
| `Error: cannot resume into worktree <path>: ...This session was not started.` | `Did not re-enter` |
| `Error: could not verify worktree <path> for this resume, so the resume was aborted...` | `Could not verify` |
| `Error: ...The worktree binding is kept.` | `Could not re-enter` |

**After `cannot resume into worktree`.** Before exiting, Claude Code clears the worktree binding, the link between the session and its worktree, and the error says that it did. Resuming the same conversation once more runs it in the current directory with no worktree isolation, so check that this directory is where the edits should land.

**If the same error repeats on every attempt,** there are two known causes:

1. Claude Code is older than v2.1.260. Those versions didn't write the cleared binding, so each retry of the same resume failed identically.
2. Transcript writes are suppressed. The clear can't be saved, and the error states that the same command will be refused again. It names two ways to proceed without the worktree: pass `--fork-session`, or start a new conversation.